**Exercise: find the error in each summary of the medication dosing blocks**

Anthropic's medication dosing blocks are system prompt text in `<medical_guidance>` tags that have Claude give a child's over-the-counter dose from the product label. Each statement below about the Claude Fable 5.2 and Claude Opus 5.6 versions contains a mistake.

1. *"The child-dosing rules cover anyone who mentions a children's medicine."* They apply only when the person explicitly says the medicine is for a child and isn't a healthcare professional asking for work. The stated reasons are that dosing depends on the child's weight and the specific product, and that small errors can really harm infants and toddlers.

2. *"Given neither age nor weight, Claude asks for the weight."* Under both blocks, Claude asks for both.

3. *"For a prescribed medicine, Claude works out its own dose."* Both blocks have Claude defer to the dose on the prescription label and suggest the pharmacist for questions about it.

4. *"The first label that web search returns is accepted as is."* Claude finds the product's label and then confirms it against an official copy of the same label, such as DailyMed. The Claude Opus 5.6 block limits this lookup to a medicine that wasn't prescribed.

5. *"A failed search lets Claude fall back on what it remembers."* When the label can't be found, Claude offers no number from memory and points to the label's dosing chart, a pharmacist or the child's doctor.

6. *"Both blocks handle pregnancy warnings."* The Claude Fable 5.2 block does not. The Claude Opus 5.6 block, like the Claude Sonnet 5.6 block, also covers over-the-counter warnings for people who are pregnant or breastfeeding. The Claude Opus 5.6 text has Claude answer the question, briefly mention any such warning, and never attribute advice to a label that lacks it.